**I assumed that adding my own system prompt in the Claude Agent SDK means giving up Claude Code's. Is it one or the other?**

You can have both. Pass `system_prompt` as a preset with an `append` value, and the Claude Agent SDK keeps Claude Code's default system prompt and adds your text to it. In Python:

```python
options = ClaudeAgentOptions(
    cwd=str(TARGET_DIR),
    system_prompt={"type": "preset", "preset": "claude_code", "append": ENGAGEMENT_CONTEXT},
)
```

The Claude Cookbook vulnerability detection agent does this to append `ENGAGEMENT_CONTEXT`, a block of text stating the scope and ground rules of the security assessment, while `TARGET_DIR` is the folder under review. Keeping the preset has a practical benefit: the default prompt already tells the agent its working directory, so the agent never has to guess its own location.